Displaying a single item from Claude Academy, Anthropic's free learning site, is the task of one specific tool among the four that Claude receives. The item takes the form of a card, which is interactive and readable in place, only when the app in use supports cards. The Claude Academy connector calls this read-only tool `show_content`.